**A coworker told me to click Customize in the Claude sidebar to manage my connectors, but my sidebar has no such item. Am I missing a feature?**

Probably not; sidebars vary. In the Claude apps, connectors, skills, and plugins are managed from **Customize** in the sidebar, which you can also reach at claude.ai/customize. Some sidebars show **Plugins** or **Explore** instead, and if yours shows one of those, that is where you manage them.

All three kinds of add-on are handled in that one place: connectors (apps you've linked, such as Gmail or Slack), skills (written steps for how you like a task done), and plugins (bundles of skills and connectors for your role).